A new developer at a regional bank, Tomás, has been asked to draft an API for branch appointments. He has three questions: whether something similar already exists among the company's many APIs, how to get a first version out of a plain description, and whether the result will meet the rules his organization sets for API design.

Swagger, available in the Claude marketplace, describes a capability for each. According to its listing, Swagger can explore and search a user's API library with full context, which fits his check for existing work. The listing says it can generate APIs from natural language, so his written description of appointments could be the starting point. It also says Swagger can validate specifications against organizational governance policies, meaning the organization's own rules for its APIs. All of this is done through natural conversation.